Three announcement channels in Slack feed Devon's job writing help articles, and he skims all of them daily in case a launch needs new documentation. Most days, nothing does.

Claude Tag can watch named channels as a routine (standing work that runs on a schedule) and post in the current channel when something matches a topic. Devon sends this in his own team's channel:

```text
@Claude watch #product-announce, #eng-announce, and #design-announce. Once a day, post here if anything is relevant to user education. Skip days with nothing.
```

The message names both the channels and the topic, which is what keeps a watch useful. A watch isn't limited to other channels, either. If Devon wants coverage of the channel he is typing in, he can tell Claude to "keep an eye on this channel and post a morning summary".